# A conversation about Google Cloud projects and ZDR

Two engineers are preparing to accept the Platform Zero Data Retention terms. Their company serves its customers ("end customers") through Claude Models on Google Cloud (Google managed), and some of those customers aren't eligible for zero data retention (ZDR).

**Priya:** Can we accept now and roll back if the wrong project gets ZDR?

**Tomás:** There is no rollback for us on this platform. Our Anthropic account team might be unable to reverse it too.

**Priya:** Which projects are exposed?

**Tomás:** Potentially every project linked to the company. That includes projects linked later, by us or by Anthropic. It might even extend to models that the terms don't cover.

**Priya:** The project has a data retention setting in Google Cloud.

**Tomás:** That setting might not stop it.

**Priya:** So where do requests for ineligible customers go?

**Tomás:** Into a new project, configured for the 30-day data retention requirement of the models it uses. We ask the account team to keep ZDR off it, and it stays unlinked in the Verification Portal until they confirm.

**Priya:** Those requests already run in a linked project. Can it stay?

**Tomás:** Since we haven't accepted yet, yes. We can ask the team to keep ZDR off that project instead. All of the project then has to meet the retention requirement, and we hold our acceptance until they confirm.

**Priya:** And how do we know that ZDR is live for eligible customers?

**Tomás:** The account team tells us, as it does for Amazon Bedrock and Microsoft Foundry. On the other platforms, such as the Claude API, companies check retention settings and send a test request themselves.